Search result content blocks, written with `"type": "search_result"`, are a stable Claude Platform feature that works on every Claude model. A block wraps a piece of your own text together with a `source` and a `title`, and Claude can cite it the way it cites web search results when citations are enabled. Because model support is universal, a retrieval-augmented generation (RAG) application built on these blocks isn't tied to one model family or version.